**`response1.container.id` in the Python SDK**

In the Claude API Python SDK, `container.id` on a `client.messages.create(...)` response identifies the sandbox container that the code execution tool used. Passing it as `container` in a later call that also lists the tool runs that call in the same container, so earlier files can be read. The later `messages` list needs only the new user turn. Containers expire 30 days after creation and cannot be reused after that.

```python
client = anthropic.Anthropic()

response1 = client.messages.create(
    model="claude-opus-5-6",
    max_tokens=4096,
    messages=[{"role": "user", "content": "Write a file with a random number and save it to '/tmp/number.txt'"}],
    tools=[{"type": "code_execution_20250825", "name": "code_execution"}],
)

response2 = client.messages.create(
    container=response1.container.id,
    model="claude-opus-5-6",
    max_tokens=4096,
    messages=[{"role": "user", "content": "Read the number from '/tmp/number.txt' and calculate its square"}],
    tools=[{"type": "code_execution_20250825", "name": "code_execution"}],
)
```